A freelance web developer has been hired by a bicycle shop to add an automated support assistant from Zoom to its website. She wants a short account of what happens on the page and in what order, and she doesn't want to read an entire documentation tree to get it.

The Zoom plugin covers this. It is a partner-built Claude plugin in the anthropics/knowledge-work-plugins GitHub repository, made for planning, building and debugging Zoom integrations, and it routes people to the right Zoom references. Its virtual-agent skill includes a web reference page on lifecycle and events for Zoom Virtual Agent:

```text
partner-built/zoom-plugin/skills/virtual-agent/web/concepts/lifecycle-and-events.md
```

That page lists the lifecycle steps, the events and the methods for the web. To use the plugin, she installs the `partner-built/zoom-plugin` directory as a local Claude plugin; its manifest is at `.claude-plugin/plugin.json`.